`files[]` and `release_notes` are the body fields of the create-version request in the Claude Enterprise Plugins API (`POST /v1/organizations/plugins/{plugin_id}/versions`). They are the same fields used to create a plugin, and the same upload requirements apply. One extra rule holds: the `name` in the uploaded manifest must equal the existing plugin's `name`. A mismatched name or an upload that breaks the requirements returns `400`, and a request body over 200 MB returns `413`.